A freelance event planner likes to know what she is installing. She has found a way to make animated schedule cards for a conference lobby, but first she wants a list of its parts and of any outside site it reaches.

The Claude marketplace listing for the Video Generator plugin from MegaScenes names two components under "What's included." The first is "Video Generator Megascenesapp", which connects to megascenes.com. The second is "motion-title-cards", which is meant for cases where a person wants animated text cards as a finished MP4; it directs Claude to render the supplied titles and supporting sentences with MegaScenes and give back the file link. So the planner's answer is two parts: one provides the connection to megascenes.com, and the other describes when and how to make the cards.